A sheet-music marketplace stores sellers' uploads for use with Claude. Its developer built one throttle for adding files and another for fetching them, assuming each kind of call had its own allowance. On busy days, both fail together.

The Claude Files API has a single per-organization rate limit, shared across upload, list, retrieve, download, and delete operations. A wave of downloads draws on the same allowance as new uploads, and listing or deleting files does too. The fix is one throttle that counts all five operations across the organization.

Messages API calls stay out of that count. The Files API limit is separate from the Messages API limits on requests, input tokens, and output tokens per minute. Set the throttle from the currently published Files API rate limit.